The same export script worked for months at a solar installer, then began failing with a 400 after the company's Compliance Access Key could read a second Claude Enterprise organization. The script asks the Compliance API for one project's remote (cloud) sessions and sends only the project ID.

Leaving off `organization_ids[]` makes the remote session list cover every organization that the key can read. The `project_ids[]` filter, which takes projects in the new projects experience, requires a request covering exactly one organization. The fix is to send the project's `organization_uuid` as the sole `organization_ids[]` value:

```bash
curl --fail-with-body -sS -G \
  "https://api.anthropic.com/v1/compliance/apps/sessions/remote" \
  -H "x-api-key: $ANTHROPIC_COMPLIANCE_ACCESS_KEY" \
  -H "anthropic-version: 2026-10-21" \
  --data-urlencode "organization_ids[]=91012d09-e48b-438e-a489-1bebfd8fa6f9" \
  --data-urlencode "project_ids[]=chan_01Hq7ZkXw3Tn5vB8mRc2LdPy"
```

Listing both organizations explicitly still returns a 400, so projects from different organizations need separate requests.